`stopping` is the state that a self-hosted Claude Managed Agents work item (beta) enters by default after a call to `POST /v1/environments/{environment_id}/work/{work_id}/stop`. The worker learns of it at its next lease heartbeat. It then cancels the tool calls that the session has in flight and confirms the shutdown. Once that confirmation is given, the work item changes to `stopped`.